**Q: We've got a new advisor starting soon, and ramp-up always drags on. Is there something in Claude for Financial Advisors meant for new hires?**

A: There is. The Claude for Financial Advisors plugin includes a skill called Advisor onboarding. Skills are workflows that use information from connected systems to help with a specific task, and this one does two things. It connects the firm's tools, and it runs the first meeting prep automatically. Anthropic says this helps a new advisor be productive on day one instead of week three. That timeline is Anthropic's own description of what Advisor onboarding helps achieve.